**Trace: following "req-1" from submission to the console**

One labeled request makes a round trip through the Message Batches API here, using the Anthropic C# SDK. The variable `client` is an `AnthropicClient`.

*Stage 1: the label leaves.* The request goes out inside a batch, tagged with the `CustomID` value `"req-1"`.

```csharp
var batch = await client.Messages.Batches.Create(new BatchCreateParams
{
    Requests = [ new() { CustomID = "req-1", Params = new() {
        Model = "claude-opus-5-6", MaxTokens = 1024,
        Messages = [new UserMessageParam { Content = "Hello" }] } } ]
});
```

The program now holds a second identifier, `batch.ID`, which names the batch as a whole.

*Stage 2: the program waits.* While the status is anything other than `"ended"`, each pass sleeps a minute and hands `batch.ID` to `Retrieve` for a fresh copy.

```csharp
while (batch.ProcessingStatus != "ended")
{
    await Task.Delay(TimeSpan.FromSeconds(60));
    batch = await client.Messages.Batches.Retrieve(batch.ID);
}
```

*Stage 3: the label returns.* The same `batch.ID` goes to `ResultsStreaming`, and `"req-1"` reappears as `item.CustomID`.

```csharp
await foreach (var item in client.Messages.Batches.ResultsStreaming(batch.ID))
{
    if (item.Result.TryPickSucceeded(out var ok))
        foreach (var text in ok.Message.Content.Select(b => b.Value).OfType<TextBlock>())
            Console.WriteLine($"{item.CustomID}: {text.Text}");
    else if (item.Result.TryPickErrored(out var failed))
        Console.WriteLine($"{item.CustomID}: {failed.Error.Error.Type.Raw()}");
}
```

On success, `Select` unwraps each content block's `Value`, `OfType<TextBlock>()` keeps the text blocks, and `Text` supplies the words. Whichever branch runs, the printed line opens with `req-1:`. That prefix matters once a batch holds many requests, because the stream promises no particular order and the label is what connects a line to the request behind it.